**Q: What do I need in place before giving a team a shared budget on Claude Enterprise?**

The feature is called a pooled group budget: one monthly amount that all members of a group draw from. It's in beta for Enterprise plan organizations. Check three things first.

1. The group exists in Organization settings > Groups.
2. The group has a monthly spend limit. This is required because the pooled budget sits on top of that limit.
3. You've chosen a group to start with. A single team with a clear owner is a good first choice.

With those settled, you can set the pooled budget from the group's row in Organization settings > Usage.